Callers of the Zoom plugin's Node.js transcription proxy can choose only one setting, the language, by putting `language` in the request body; leaving it out yields `'en-US'`. The other two settings sent to Zoom Scribe are hard-coded: `word_time_offsets: true` and `channel_separation: false`. All three travel in an object named `config`, which the Fast Mode Node Example builds for each request and includes in both its multipart call and its JSON call. The default comes from this line:

```js
language: req.body.language || 'en-US',
```